Choosing the model that best fits a particular business need was an option Anthropic gave teams on May 1, 2024. The choice covered the whole Claude 3 model family, with Opus, Sonnet and Haiku all included, and Anthropic said the models were tailored for different use cases. Teams and business users got this access through the plan announced that day, the Claude Team plan.